**Sending a short-lived token to a gateway from Claude Code**

Some gateways need a short-lived token before they accept a model request. Claude Code can supply one by way of a command that adds HTTP headers to its model requests. The setting that names this command is `customHeadersHelper`, and it arrived with the Claude Code 2.1.341 release of December 9, 2026.